Orchestrator-to-subagent communication in a multi-agent setup on Claude Fable 5 can be asynchronous or blocking. The orchestrator is the agent that hands out subtasks, and subagents are the agents that carry them out. The asynchronous style is preferred over waiting until each subagent returns. Subagents that stay alive and hold on to their context across subtasks bring further gains: cache reads save time and cost, and the run avoids bottlenecking on the slowest subagent.